**Session-local `agent.tools` and `agent.mcp_servers`**

`agent.tools` and `agent.mcp_servers` on a Claude Managed Agents session are session-local, and a session update can override them. The same update can override `title` and `metadata`, the user-provided key-value pairs limited to 8 keys. `vault_ids`, the session's references to MCP credentials, is excluded: it is create-only, and an update request that sets it is rejected.